Access Transparency approval is something Anthropic grants to an organization, and it should be in place before you attach a customer-managed encryption key (CMEK) to a workspace on Claude Platform on AWS. The Compliance API must be on as well. If the approval is missing or the Compliance API is off, Anthropic can refuse to attach the key.